**Q: Missing or conflicting facts during a website rewrite: how does the seo-ai-visibility skill say to handle them?**

The seo-ai-visibility skill in Anthropic's small-business plugin tells Claude to ask the business owner once, in a single batch, and then write. Its sample list asks for six confirmations: whether the standard tune-up price is current, an emergency response time the owner will stand behind, which towns are and are not served, the license number, the founding year where the About page and footer disagree, and Saturday hours where the site and Google listing disagree. Where an answer does not come back, Claude is told to leave a visible gap rather than a guess. "PRICE TO CONFIRM" is a fine thing to hand an owner, and a made-up price on a live page is not.